**Q: My prototype lives on a subdomain that my hosting provider gave me. Is that fine as the homepage when I publish a Linked billing app on Claude Platform?**

No. The homepage has to be on a domain of your own, and a hosting service's shared domain doesn't qualify. Before publishing a Linked billing app, a Claude Platform OAuth beta feature, set its homepage in the Claude Console, either in the **Prove your domain** checklist step on the app's page or on the **Appearance** tab.

You also need the ability to edit that domain's DNS records, because publishing can ask you to add a record that proves control. The exception is a domain that your organization has already proven, where DNS access isn't required.